**Decision guide: does your platform need Claude Platform user profiles?**

A user profile is a record that lets Anthropic attribute Claude API requests to one of your end customers, meaning a person or company using Claude through your product. The feature is meant for anyone offering Claude to people outside their own company, and that includes gateways, routers and resellers. Sort your traffic by who it is for.

**Is the traffic your own usage?** User profiles are not needed.

**Does the end customer get zero data retention (ZDR) from you?** On certain models, user profiles are required for these customers. Also on certain models, you need ZDR terms before offering end customers ZDR in promptable offerings. Your Anthropic account team can tell you whether the models you offer are affected and by what date user profiles must be set up. Offering any model with standard data retention does not call for the ZDR terms.

**Does the end customer use an Anthropic program through you?** For programs such as the Cyber Verification Program, user profiles are required.

**Is it any other end customer?** User profiles are required if Anthropic has told you that your platform must use them.

**Can your end users direct or prompt the model?** End users are the people outside your company who use your product or service. If they cannot direct or prompt the model, talk to your account team before creating any user profiles.

**Still unsure?** When Anthropic has not said that you need user profiles, or part of your product is unclear, ask your account team. Without one, ask Anthropic support.